**`renderExistingParticipants()`**

`renderExistingParticipants()` is a function in the Zoom plugin's Zoom Video SDK for Web example, in Anthropic's knowledge-work-plugins repository, that displays people already in the session. It waits 500 ms so that all participants are loaded, fetches them with `client.getAllUser()`, and attaches video for each one whose `bVideoOn` is true, skipping the current user.

```javascript
async function renderExistingParticipants() {
  await new Promise(resolve => setTimeout(resolve, 500));

  const users = client.getAllUser();
  const currentUserId = client.getCurrentUserInfo().userId;

  for (const user of users) {
    if (user.bVideoOn && user.userId !== currentUserId) {
      const element = await stream.attachVideo(user.userId, VideoQuality.Video_360P);
      document.getElementById(`video-${user.userId}`).appendChild(element);
    }
  }
}
```